"Secure the CA key" is the last step of the "Your own CA" certificate option when you install a Claude Enterprise MCP tunnel with Helm. It follows the creation of `tunnel-ca`, the Kubernetes Secret that gives your certificate authority (CA) to the setup component. What you do with `ca.key` depends on where the CA came from. For a CA that you just created, move the file from its directory to your secrets manager. For a CA that you reused, delete your working copy of the file.